A platform administrator's agents can reach many sites while they research suppliers, but one billing key is only meant for the billing provider's API. She wants that key filled in on requests to that host alone.

In the Claude API's Managed Agents beta, the `networking` object of an `environment_variable` vault credential sets the outbound hosts on which the secret is substituted. With `type: "unrestricted"`, the secret is substituted on any host that the session's Environment network policy permits egress to, and that policy is the only boundary on where the secret can reach. With `type: "limited"`, it is substituted only on requests to the hosts in `allowed_hosts`.

She should choose `limited` inside `auth` when calling POST `/v1/vaults/{vault_id}/credentials`:

```json
"networking": {"type": "limited", "allowed_hosts": ["api.example.com"]}
```

The response's `auth.networking` shows the type and, for `limited`, the host list.